**Our plan as an EFS platform on Amazon Bedrock: we host the S3 bucket, and the customer's staff handle the Safety Case reviews. Does that split work?**

That arrangement isn't one of the options, since storage and review go together under Enterprise Frontier Safeguards (EFS). The party holding the S3 bucket and KMS key for an eligible end customer is also the party that reviews Safety Cases. Keep the bucket and key yourself, and the customer's data lands in your bucket with you as reviewer. Have the end customer hold them, and the data goes to their bucket and they do the reviewing. You make this choice for each eligible end customer.